**How a deny verdict survives formatting errors in Inference hooks**

A `deny` verdict in Inference hooks, available only to Claude Enterprise organizations, is never discarded over a formatting problem. The verdict is the JSON body that your AI security server, the HTTPS service Anthropic calls, returns with HTTP 200. If `deny_reason`, the text for the end user, exceeds 500 characters, Anthropic truncates it. If `reference_id`, the server's identifier for the evaluation, is malformed, Anthropic drops it silently. In both cases the `action` is still honored and the request is rejected.